**Setting the IAM role that a Bedrock session runs as**

Two roles are easy to confuse in Claude Managed Agents on Amazon Bedrock (beta): the execution role of the sandbox named by `environment_id`, and the IAM role in your account that the session itself runs as. The second is set in the `POST /anthropic/v1/sessions` body with an object of type `aws_role`. Older code set it with a top-level `role_arn`, and combining the old and new fields returns a 400 error. New code should use `execution_identity`:

```json
"execution_identity": {"type": "aws_role", "role_arn": "<role ARN>"}
```